Anyone who wants Claude to apply a packaged work approach, known as a Skill, first needs Code execution and file creation switched on. On four plans, namely Free, Pro, Max and Ultra, the user can verify this personally, whereas Team and Enterprise leave the control with an organization Owner. For those four plans, the check happens in Claude under Settings > Capabilities.